The executive director of a small food bank applied months ago to bring in a fellow, and she has since heard that much about the process has changed. She wants one place that explains what happens next. The webinar "Claude Corps Cohort 2: How to Become a Host Organization" is aimed at organizations in her position, ones that applied to host Claude Corps fellows. It is available on demand. In it, Anthropic, CodePath and Social Finance walk through the Cohort 2 timeline, the revised intake interview process, how selection and matching work, and what the agreements and grants involve. The featured speakers are Christian McIntire of Customer Success at Anthropic, Chris Coleman, Chief Product Officer at CodePath, and Jake Edwards, Managing Director, Impact Investments, at Social Finance.